# Deleting a Managed Agents session: the Delete Session endpoint

The Claude API has a beta endpoint called Delete Session for removing a Managed Agents session. Its route is:

```
DELETE /v1/sessions/{session_id}
```

Deletion through this route is permanent.

## Identifying the target

The session to remove is named in the URL. The endpoint has a single path parameter, `session_id`, which is a string such as `sesn_011CZkZAtmR3yMPDzynEDxu7`. A request for that session goes to `/v1/sessions/sesn_011CZkZAtmR3yMPDzynEDxu7` with the HTTP method DELETE.

## Headers

Three request headers are defined for Delete Session, and each of them is optional:

| Header | Type |
|---|---|
| `anthropic-version` | string |
| `anthropic-beta` | array of AnthropicBeta values |
| `anthropic-workspace-id` | string |

`anthropic-beta` is the only one of the three that is typed as an array. The other two hold a single string each.

## What comes back

The endpoint answers with a `BetaManagedAgentsDeletedSession` object. It serves as the confirmation that the session has been permanently deleted, and it has three fields:

- `type`, whose value is always `"session_deleted"`
- `session_id`, a string
- `id`, a string that is deprecated

The word `Beta` in the object's name matches the status of the endpoint, which belongs to the beta part of the Claude API.